**Thinking events with nothing in them**

A log of a Claude Messages API stream might show a `thinking` block whose `thinking_delta` events, from first to last, contain an empty `thinking` string. At least one such event is sent for each `thinking` block, even though none of them has text to display. This is the defined streaming behavior for one of the thinking `display` values. A request produces it by using `display: "omitted"`, whereas `"summarized"` puts a summary of the thinking in those events.